Because zero data retention (ZDR) can span a full account, project, or subscription on cloud platforms, a company shouldn't guess at how to route Claude traffic for customers that Anthropic approved after they applied for ZDR. Its account team supplies that answer. When the cloud platform in question is Microsoft Foundry, the company also asks the account team to link its Foundry organization.